Billing texture is the basis for projecting a candidate cell's cost in a search over Claude model tiers and effort levels. The projection multiplies the tier's token prices by a measured token profile matched to the candidate's effort, so a low-effort candidate projects from a low-effort cell's profile. Borrowing the profile of the incumbent (the current best passing cell) at a higher effort overstates the candidate by roughly the effort ratio. One measured case read 2.8× too high that way, and the effort-matched projection reversed the verdict to cheaper than the incumbent.